**Claude made us a lot of spreadsheets and decks. Does the org export back those up?**

*My team has Claude build Excel models and PowerPoint decks every week. I figured our Primary Owner's export would capture all of them, so nobody has been saving copies. Are we fine?*

You shouldn't rely on the export for that. A Claude organization data export, run by the Primary Owner of a Team or Enterprise plan, leaves out the Word, Excel, PowerPoint, and PDF files that Claude creates. Each user should download those files from the chat while they're available. Enterprise organizations that use the Compliance API have a possible second route, since they may also be able to retrieve the files through it.